The Upwork plugin for Claude gives its listed tools names that begin with the prefix `upwork__`, written with two underscores. Its search tools include these three:

```
upwork__find_freelancers
upwork__find_jobs
upwork__find_saved_jobs
```

After the prefix, each of the three names continues with `find_` and then the thing searched for: freelancers, jobs or saved jobs.